**`ReActAgent` answering across two documents**

LlamaIndex's `ReActAgent`, an agent that reasons and calls tools in turn, handles a question spanning two filings in the Claude Cookbook ReAct agent tutorial (March 2, 2024, Python, Claude Opus 5.5). Its QueryEngine tools, `lyft_10k` and `uber_10k`, each retrieve from one company's 2021 10-K. Given the request below, the agent called `lyft_10k` first and `uber_10k` second. It then merged the two observations, meaning the tool responses, into a single answer with a comparison and an analysis.

```python
response = agent.chat(
    "Compare and contrast the revenue growth of Uber and Lyft in 2021, then give an analysis"
)
```